Seeing what AI agents are doing across a fleet of endpoints, without leaving Claude, is the stated purpose of a plugin in the Claude marketplace on claude.com. That plugin is Origin, and its listing carries the tagline "See what AI agents are doing across your endpoint fleet."